Hooks and custom tools both entered the Python Claude Code SDK, later renamed the Claude Agent SDK, in version 0.0.22. The custom tools were implemented as in-process MCP (Model Context Protocol) servers. A later release, version 0.1.4 of the Claude Agent SDK for Python, extended these SDK MCP servers so that their tool calls could return image content blocks.